**Ordering question. Claude Opus 5.6 was refused with two tool calls still unrun. Do the tool results or the explanatory note come first in my next message?**

The tool results come first. After a response with `stop_reason: "refusal"`, send a `user` message that opens with one error `tool_result` block for each tool call that didn't run, which is two blocks in your case. The note follows them. Anthropic's sample note, which tells Claude Opus 5.6 what happened, begins:

```text
Your response above was stopped by a safety classifier — this is not a tool or API error.
```

That layout applies when the stopped response stays in the conversation. If your application kept none of it, the placement changes: append the note as a `text` block at the end of your last `user` message instead.